A screenplay-feedback service lets writers pick a model, and its code keeps a separate table of size limits for each choice. The developer suspects that much of the table is duplicated and wants to simplify it.

For Claude Mythos 5.1, Claude Fable 5.2, Claude Opus 5.6, Claude Sonnet 5.6 and Claude Haiku 5.5, two shared constants are enough: a context window of 1M tokens and a max output of 128K tokens on the synchronous Messages API. All five also use adaptive thinking, where the model decides how much to think, steered by effort.

One per-model field stays. Adaptive thinking is listed as always on for four of the five, and Claude Haiku 5.5 is the exception. Claude Mythos 5.1 can appear in the picker only if the organization is verified through Anthropic's verification programs.